`/client-comms-log` is a skill in the legal-clinic plugin of Anthropic's claude-for-legal GitHub repository. It keeps an append-only, per-case record of contacts between a law school clinic and its clients. One of its integrations is with `/client-letter`. After a client letter has been generated and sent, the skill's guidance is to offer to log that letter as an outgoing communication. In the log's terms an outgoing entry has the direction `out`, meaning clinic to client, and `letter` is one of the listed mediums.